**Which Opus, Sonnet and Haiku IDs work with Managed Agents?**

*We still pin `claude-opus-4-6` and `claude-haiku-4-5-20251001`. I figured Claude Managed Agents only takes the 5.x generation. Do we have to upgrade first?*

You don't. Both of your pinned IDs are supported by the Managed Agents beta. The supported models in those three families are:

- **Opus:** `claude-opus-5-6`, `claude-opus-5-5`, `claude-opus-5`, `claude-opus-4-8`, `claude-opus-4-7`, `claude-opus-4-6`, `claude-opus-4-5-20251101`
- **Sonnet:** `claude-sonnet-5-6`, `claude-sonnet-5-5`, `claude-sonnet-5`, `claude-sonnet-4-6`
- **Haiku:** `claude-haiku-5-5`, `claude-haiku-4-5-20251001`

Two of these IDs carry a date suffix, `claude-opus-4-5-20251101` and `claude-haiku-4-5-20251001`. Fable and Mythos models are supported as well.